If a mount or copy fails, or the `working_directory` cannot be created, in a session that has an `s3_mount` or `s3_object` resource, the Claude Platform's beta Bedrock API reports the problem through events of type `session.error`. Code that reads these events should not assume one of those three failures every time, since the same event type can also carry other causes.